The Compliance API's Activity Feed contains events such as Claude sign-ins, role changes, and saves of the Claude Desktop configuration and permission policies. In an Enterprise Admin Console deployment, Anthropic stores these events only when they happen while the **Compliance API** switch is on. Turning the switch off doesn't delete events that Anthropic has already recorded. An event can include email addresses of the people involved and the IP address and user agent of the person who acted.